A refused consent or a missed deadline after closing can raise questions about purchase agreement breach and indemnification. Analyzing those consequences is the attorney's job, and the tracker's part is only to flag that the situation has arisen. This division of work is set out in the integration-management skill of Anthropic's corporate-legal plugin (claude-for-legal repository), which says it gives no advice on indemnification claims or breach.